Sentence guidance in the `k12-check-for-understanding` skill, from Anthropic's anthropics/k12-teacher-skills repository, applies to the text students read. Each sentence carries one idea, puts the actor first, uses the present tense and avoids idioms. Length depends on the grade band: about 8 words for K–2, about 12 words with at most one subordinate clause for grades 3–5, and about 15 words for grades 6–8. For grades 9–12, length comes from the mathematics. Claude is told to split any sentence that runs past its band.